**What goes in Authorization endpoint when the redirect fails to load**

The **Authorization endpoint** field of a Tunnel OAuth configuration should hold the sign-in URL, and members' browsers must be able to open that URL. This matters when sign-in for an MCP tunnel connector in Claude Enterprise sends people to a tunnel address that never loads. The broader fix is to decide how Claude finds the OAuth endpoints and then use the method you picked. Setting this field is the step that applies when the method you picked is a Tunnel OAuth configuration.